**Q: A colleague sent me account instructions for Claude Platform on AWS. Our subscription is Claude Enterprise, bought through AWS Marketplace. Same marketplace, so the same steps apply?**

They don't carry over. The two products share a purchasing channel, AWS Marketplace, but they are different offerings. Claude Enterprise procured through AWS Marketplace is a claude.ai plan, which gives people the Claude chat product. It is not an API platform, you manage it at claude.ai, and its account and migration behavior differ from those of Claude Platform on AWS.

Claude Platform on AWS is the one built for developers: it is the Claude API platform, managed in the Claude Console and the AWS Console. For questions about the Enterprise plan, use the Claude Help Center at support.claude.com.